Priya is building a travel-desk assistant in Python. In a single turn Claude asks for two things, a lookup of available tools and a currency conversion, and she is unsure whether each answer should go back as its own message.

The Claude Cookbook recipe "Tool search with embeddings" (November 24, 2025), written with the Anthropic Python SDK, sends them together. Its loop gathers one `tool_result` block for each `tool_use` block in Claude's turn and appends the whole list as a single user message. A result holds either the tool references returned for `tool_search` (the tool that finds other tools) or the output of an executed tool.

```python
tool_results.append(
    {
        "type": "tool_result",
        "tool_use_id": tool_use_id,
        "content": tool_references,  # or the executed tool's output
    }
)

# after all blocks in the turn are handled
if tool_results:
    messages.append({"role": "user", "content": tool_results})
```

The recipe's requests carry the beta header `anthropic-beta: advanced-tool-use-2025-11-20`, which enables tool definitions in tool results.